Two brothers build a scheduling tool for dental offices and have nobody else to read their code. They want feedback when a change is proposed, and again whenever one of them pushes a fix to it. The basic automatic review workflow for Claude Code Action, a Claude Code action for GitHub pull requests and issues, does this without progress tracking. In `docs/solutions.md` of anthropics/claude-code-action, its trigger reads:

```yaml
name: Claude Auto Review
on:
  pull_request:
    types: [opened, synchronize]
```

The `opened` type covers a newly opened pull request, and `synchronize` means new commits, so the follow-up fix triggers the workflow as well. The expected output is that Claude posts review comments directly to the pull request, with inline annotations where appropriate. Pull requests from forks are skipped unless `allow_fork_prs` is `true`.